**`d0`/`c0`/`y0` and `d%`/`c%`/`y%` in Claude Code's vim mode**

Two sets of operator combinations in Claude Code's vim NORMAL mode differ in where they end. `d0`, `c0` and `y0` delete, change, or yank (copy) from the cursor back to the beginning of the line. `d%`, `c%` and `y%` delete, change, or yank from the cursor through the bracket that `%` jumps to, where `%` is the motion to the matching `()`, `[]` or `{}` bracket. The three `%` commands require Claude Code v2.1.301 or later.